Some Canva features depend on the account's plan and on the permissions granted at connection. The canva-creator skill in Anthropic's small-business plugin notes, for example, that reading and autofilling brand templates are Enterprise features and that the `brandtemplate:content:read` scope is Enterprise only. Its Canva Connect API reference maps a missing scope or a wrong tier to one error code, `PERMISSION_DENIED`. When it appears, Claude's instructions are to verify the tier and request that the user reconnect Canva with the right scopes.